A sales operations lead receives a triage saying a prospect's confidentiality agreement passed, and he wants to see what was checked and where it goes now. The GREEN output of the nda-review skill in Anthropic's commercial-legal plugin (claude-for-legal repository) covers both points. Its executive summary reads: "No red flags identified under the playbook. Route for signature per standard process." A table follows with one row per playbook check, showing pass or fail and the section of the plugin config it refers to:

```markdown
| Check | Status | Playbook reference |
|---|---|---|
| [Each playbook check] | [pass/fail] | [`~/.claude/plugins/config/claude-for-legal/commercial-legal/CLAUDE.md` section] |
```

The next step is either to submit the NDA to the standard NDA workflow in the team's CLM or to send it for signature to the approver named in that config file.